An app built on the TypeScript Agent SDK can fail with `Native CLI binary for <platform>-<arch> not found` once it ships as a single-file executable made by `bun build --compile`. The cause is that `require.resolve` doesn't function inside `$bunfs`, the virtual filesystem of the compiled executable. The SDK needs a real path to the Claude Code binary. Embed that binary as a file asset, have `extractFromBunfs()` from `@anthropic-ai/claude-agent-sdk/extract` copy it out when the app starts, and supply the result as `pathToClaudeCodeExecutable`.